**Q: `bash_20250124` looks old next to the 2026 tool types. Should I be looking for a newer one? Same question for memory, and I've never even heard of the wait tool.**

Use the strings below, since each of these three Claude API tools is listed with a single `type`:

- Bash tool: `bash_20250124`
- Memory tool: `memory_20250818`
- Wait tool: `wait_20261101`

All three are client tools, meaning Anthropic defines the schema and your application handles execution. No beta header is required for any of them. An early date isn't a sign of neglect: Anthropic releases a new dated version when a tool's behavior, schema or model support changes. The wait tool is part of the async tools feature, which has its own list of supported models.